`.github/workflows/workflow-hardening.yml` is the automated check on workflow protections in anthropics/claude-agent-sdk-python. It fails when a job that runs the Claude Code action or mentions `ANTHROPIC_FEDERATION_RULE_ID` breaks the firewall-runner protection (`runs-on: ubuntu-24.04-firewall`) or the auto-permission-mode protection (`--permission-mode auto`). It also fails when the network allow list is missing, empty, not `mode: enforce`, or names a host with `*`. A job that calls Claude another way is invisible to it, so new workflows are to be checked by hand too.